**Q: Haiku 5.5 in Claude Code: which version added it, and what does it cost?**

Claude Code 2.1.293 added Claude Haiku 5.5, with the model ID `claude-haiku-5-5`, and made it the default Haiku model on the Anthropic API. The model has a 1M context. The changelog lists two price tiers per Mtok (million tokens): $0.10/$0.50 as the standard rate, and $0.50/$2.50 for prompts over 100K. The higher tier is five times the lower one on both figures, so a prompt that uses much of the 1M context falls under the more expensive pricing. The statement about the default names only the Anthropic API.